**Q: New to Claude Code here. If I turn on fast mode today, do I have to turn it on again tomorrow, or does it remember?**

On the Anthropic API it remembers by default. Fast mode that you turn on in an interactive session, for example with `/fast`, persists across sessions on a supported model. The supported models on the Anthropic API are Fable 5.2, Opus 5.5, and Opus 5 (where fast mode is a research preview).

Fable 5.2 has an extra condition: fast mode persists on it only if you turned it on while using Fable 5.2. Enabling it on Opus 5.5 doesn't meet that condition.

If `fastModePerSessionOptIn` is `true` in a settings file, the default no longer holds, and every session starts with fast mode off.